**Where the answers go: four interview questions compared**

Several questions in the cold-start interview of the commercial-legal plugin, part of Anthropic's claude-for-legal GitHub repository, exist because another part of the plugin depends on the reply. The cold-start interview is the first-run conversation that writes a team's practice profile. The table compares four of its questions.

| Question | What uses the answer | Effect |
|---|---|---|
| Who signs off on terms and decisions above the user's authority? | /escalation-flagger and /review | /escalation-flagger drafts the escalation ask using the matrix. /review decides whether a flagged term falls within the user's own authority or someone else's. |
| Should routing be confirmed before a review? | The `confirm_routing` preference | The reviewer either confirms the routing decision with the user first or proceeds silently. The default is on. |
| What happens to the output of an NDA triage? | Every NDA review | The answer is appended as a standing instruction. |
| Where do fully executed contracts live? | The deal-debrief and renewal-watcher agents | Their weekly sweeps crawl that location for recently signed agreements and upcoming cancel-by dates. |

A routing decision, in the sense of `confirm_routing`, covers which skills will run on a contract and which exhibits attach to which skill. The interview asks which behavior the user prefers.

For the NDA closing action, the interview offers examples: emailing the output and the NDA to a team inbox, submitting to the NDA workflow of the CLM (contract lifecycle management system), or forwarding to a contracts manager.

The first three questions belong to Part 3, on escalation. The storage question opens Part 4 and is asked before Claude requests any seed documents, the templates and signed agreements from which it learns the team's positions.